**`CLAUDE_CODE_WEBFETCH_DEADLINE_MS`**

`CLAUDE_CODE_WEBFETCH_DEADLINE_MS` sets the longest time, in milliseconds, that Claude Code's WebFetch tool waits for a page to download. Redirects that WebFetch follows count toward the same bound. When the download is still incomplete at that point, it fails with a deadline error.

The default is `300000`, which is five minutes, and `0` removes the limit. The value must be plain digits; a decimal or another spelling keeps the default. This example allows ten minutes:

```bash
export CLAUDE_CODE_WEBFETCH_DEADLINE_MS="600000"
claude
```

The variable requires Claude Code v2.1.268 or later.